A developer testing a board-game rules assistant sends its very first large request and sees `input_tokens` close to zero. The number looks like a bug, as though the rulebook never arrived. It is the expected result for prompt caching in the Claude Messages API when the request uses four breakpoints, `"cache_control": {"type": "ephemeral"}` markers placed on the last tool, the instructions block, the RAG documents block (the rulebook text) and the final user message.

The `input_tokens` field counts only tokens after the final breakpoint, and with that breakpoint on the final user message almost nothing remains. The prompt appears instead in `cache_creation_input_tokens`, which covers every cached segment: tools, instructions, RAG documents and conversation history. `cache_read_input_tokens` is 0, since the first request has no cache hits. In the Python SDK, `print(response.usage.model_dump_json())` displays these fields.